# Profile in quotations: Alan Cowen of Hume AI

Alan Cowen is the founder of Hume AI, a voice AI company that uses Anthropic's Claude. His remarks below come from Anthropic's customer case study on Hume.

**On the field he entered.** "About 15 years ago, people were interested in understanding expressive behavior, voice and facial expression, and were classifying it in a reductive way." Cowen earned attention for this subject through PhD research in Psychology at Berkeley, where he pioneered the use of AI to understand human emotions. The case study says his work showed that traditional approaches missed over 80% of the information present in human expressions.

**On his time with large technology companies.** "I was an early advocate within those organizations for building empathy into AI models." The organizations were Google and Facebook. Before founding Hume, Cowen collaborated with their affective computing teams, the groups working on emotion in computing.

**On what he expects next.** "In a few years, voice AI will be omnipresent, serving as the primary interface for human-AI interactions. Voice AIs will have human-level emotional intelligence and indistinguishable voices." This was a forecast. He added that such systems will speak all languages and be embedded in almost every software product, smartphone, and wearable.

**On working with Anthropic.** "Hume and Anthropic are mission-driven, research-based companies with strong scientific cultures and a long-term focus on AI alignment." The case study adds that the two companies aim to ensure that, as voice AI becomes ubiquitous, it optimizes for human wellbeing and builds genuine trust with users.